# Cited and uncited content in asset-comps analyses: a comparison

The file `asset-comps/references/04-writing-style.md` in Anthropic's GitHub repository anthropics/life-sciences divides the content of an asset-comps analysis into material that Claude must always cite, with an inline link, and material that it should leave uncited.

| Always cite | Do not cite |
|---|---|
| Quantitative data (patient numbers, efficacy metrics) | General medical knowledge, such as "Phase 3 trials are larger than Phase 2" |
| Clinical endpoints and results (response rates, mean changes, p-values) | The writer's own analytical interpretations |
| Development status (who is developing what, at what stage) | Calculations performed from cited data, where the inputs are cited instead |
| Publicly reported sales and market share | |
| Dates and timelines (approval years, trial completion estimates) | |
| Patent numbers and expiry dates | |
| Safety data (adverse event rates, discontinuation rates, black box warnings) | |

The guide's list of common mistakes shows what happens when an item from the left column goes without a link. "Studies show..." fails because it does not cite the studies. "Drug X is in Phase 3" needs a link to the trial registry. "The drug was approved in 2023" needs a link to the FDA announcement or label. The guide's sample of a correct approval citation reads:

```markdown
[FDA approved the drug in June 2023](url) for adult patients
```

Two further mistakes concern quality and timing. Wikipedia, discussion boards and unreliable sources are not to be cited. Backfilling, meaning adding citations after the writing is done, is also on the list: the guide says to add each citation immediately when information is extracted from a source.